Vaults, which store per-user credentials for sessions, are part of Claude Managed Agents. The feature is in beta under the header `managed-agents-2026-04-01`, and the beta is offered on three platforms: the Claude API, Claude Platform on AWS, and Claude Models on Google Cloud (Anthropic managed). It is not eligible for zero data retention (ZDR), with a single exception for self-hosted Managed Agents under Legacy ZDR. Sessions are stateful resources, and their transcripts remain until you delete them.